**"Build a data analyst agent with Claude Managed Agents"**

This Claude Cookbook tutorial, published on April 8, 2026, builds an analyst that takes an uploaded CSV, or a zip of CSVs, and returns a narrative HTML report with interactive charts. It relies on a sandboxed environment and on file mounting. The notebook is written in Python and uses the model `claude-sonnet-5-5`. Its dependencies are installed with:

```
%pip install -q "anthropic>=2.0.0" python-dotenv
```